After a steering meeting, a manufacturing company's administrator switches off a Claude Desktop 3P feature for the whole organization. The next day, the design team is still using it.

In the Enterprise Admin Console, turning a feature off on the **Capabilities** or **Connectors** page leaves it available to any group whose permission policy keeps it on. A permission policy is a group's own set of settings, and the design group's policy has the feature enabled. To turn it off for such groups as well, the administrator clicks **Turn off for everyone** under the switch and then clicks **Save changes**.

That button doesn't exist for the switches under **Allowed surfaces**, such as the one for Code. For those, the administrator opens the group's policy at **Organization settings > People > Permission policies** and changes it there.